Free workshops in 10 US cities, together with partner webinars, were set to run through the fall, Anthropic said in a changelog entry on claude.com. That entry was the one announcing 27 new integrations, among them Shopify, Xero, Gusto, and Square, for the Claude Cowork plugin named Claude for Small Business.